**Q: My understanding is that a Claude Code plugin has to declare its MCP servers inside plugin.json. Is that the only way?**

No. A Claude Code plugin can bundle Model Context Protocol (MCP) servers in two ways, and the inline `mcpServers` field in `plugin.json` is only one of them. The other is a dedicated `.mcp.json` file at the plugin root, which is the method that the mcp-integration skill in Anthropic's plugin-dev toolkit marks as recommended.

The skill credits `.mcp.json` with clear separation of concerns, easier maintenance and a better fit for multiple servers. For the inline method, the benefits it names are a single configuration file and suitability for simple single-server plugins.